**Can I create Claude Managed Agents sessions ahead of time, say one per incoming ticket, without the agent jumping straight into work?**

Yes. Leave out `initial_events`, the optional list of events that a session processes at creation. A session created that way is registered with the status `idle` and starts no work. Its sandbox, where the agent's tools execute, is provisioned when the session first needs it. Passing an empty list counts the same as omitting the field, so code that builds the list dynamically and ends up with nothing in it also gets an `idle` session. In the Python SDK:

```python
session = client.beta.sessions.create(
    agent=AGENT_ID,
    environment_id=ENVIRONMENT_ID,
)
```

When the ticket is ready, send the session a `user.message` event.